**We turned on 30-day retention for one workspace while our EFS application was pending. It reverts automatically once we're approved, correct?**

It doesn't. The 30-day retention setting stays on after approval until you change it on the Claude Console's [Data retention](https://platform.claude.com/data-controls/retention) page, and Anthropic retains prompts and responses in that workspace while it's on.

The setting is an option for organizations with Legacy zero data retention (Legacy ZDR) during review of an Enterprise Frontier Safeguards (EFS, beta) application. In that period, an organization can use Covered Models, the models that require data retention, only with data retention, unless it already holds a data retention exemption. Turning on 30-day retention for a workspace provides it.